An old release of self-hosted Claude Managed Agents on Docker Compose doesn't know about an encryption key that was introduced during the upgrade. To roll back, carry the `CMA_STORE__CREDENTIALS_ENCRYPTION_KEY` line over from the new `.env` into the old one, and stop the old stack with `docker compose down` in its directory. A server with a key can't use unencrypted secrets, so run `cma-server reseal` from the new directory before you redeploy the old release. The log message that signals this situation is `no encryption key is configured`.